One morning a platform engineer, Kwame, finds that the environment his team had been using is gone. Nobody in the chat channel remembers touching it, and he wants its history from start to finish.

The Compliance API activity feed, `GET /v1/compliance/activities`, tracks environment lifecycle events. Four activity types cover what he needs: `environment_created`, `environment_updated`, `environment_archived` and `environment_deleted`. Every one of them identifies the environment by its tagged `environment_id`.

```
GET /v1/compliance/activities?activity_types[]=environment_created&activity_types[]=environment_updated&activity_types[]=environment_archived&activity_types[]=environment_deleted
```

Kwame picks out the records whose `environment_id` matches the missing environment and reads the `actor` on each one. That shows whether the environment was archived or deleted, and who did it. The `activity_types[]` filter cannot be combined with `exclude_activity_types[]` in the same request.